Gumroad CEO Sahil Lavingia outlined several AI uses the company was exploring at the time of Anthropic's case study on its use of Claude. "We're exploring ways AI can help creators improve product descriptions and generate new product ideas," he said. "We're also exploring AI applications for legal document generation, natural language account management, and automated content moderation." He presented these as areas of exploration.